**What an MCP client sends back after an elicitation**

After a Model Context Protocol (MCP) server on version 2026-07-28 asks the user for information with `elicitation/create`, the reply comes from the client. It always states an `action` and may carry a `content` object, whose values are limited to strings, numbers, booleans and string arrays. This reply mixes strings with a number:

```json
{
  "action": "accept",
  "content": {
    "name": "Monalisa Octocat",
    "email": "octocat@github.com",
    "age": 30
  }
}
```

The schema type for the reply is `ElicitResult`.